Docker Compose with manual credential provisioning is the setup used by the quickstart for MCP tunnels, the Claude Platform research preview that lets Claude call private MCP servers. In this setup the developer copies the tunnel's domain and token from the Claude Console and generates the certificates with OpenSSL. It is the shortest path for local testing. Production deployments follow one of two separate Anthropic guides: Deploy with Helm or Deploy with Docker Compose.